**Does a failed key press need its own error format?**

No separate format is needed. A key press that won't execute is reported like a position beyond the edge of the display or a screen capture that didn't succeed. You vary the text so that it says what happened, and keep the other fields in place:

```json
{
  "type": "tool_result",
  "tool_use_id": "toolu_01Sb4g7TkY9wLu3pX6zM8eQc",
  "toolset_name": "computer",
  "content": "Error: The Tab key press failed to run.",
  "is_error": true
}
```

The message above is an example that you would write yourself. The shared form is the `is_error: true` `tool_result` of Claude Platform's computer use toolset, `computer_toolset_20260801`.